On his first day, Kwame installs Claude Code, starts `claude` to confirm that it runs, and exits immediately. Later he clicks the team's "investigate this alert" link and nothing happens.

That link is a Claude Code deep link, and it needs the `claude-cli://` handler to be registered with the operating system. Starting an interactive session and sending nothing does not register it. On macOS, Linux and Windows, Claude Code registers the handler in either of two cases:

- You send anything to an interactive `claude` session, such as a message or `/help`.
- You start Claude Code in agent view, such as with `claude agents`, in a folder you have trusted.

Kwame's quickest fix is to run `claude`, send `/help`, exit, and click the link again.